Discarding a cached Zoom access token and asking for another takes two steps in the partner-built Zoom plugin's TypeScript token pattern. The stored token is set to an empty string and `expiresAt` is reset to 0, which is the work of `invalidate()`. After that, `getToken()` finds no usable cached token and goes to a refresh. Both steps are wrapped in one `TokenBroker` method, `forceRefresh()`:

```ts
this.invalidate();
return this.getToken();
```